**Q: Am I right that the trade-study-report skill tests the weights on every study, even when I only ask for a ranking?**

Yes. Step 4 of the trade-study-report skill, part of the Claude for Manufacturing plugin, is the sensitivity analysis, and its instruction to Claude reads "Always. Never optional." A sensitivity analysis varies the criterion weights across a plausible range to see how the ranking responds. The skill has Claude report three findings: where the winner flips, which criterion the decision actually rests on, and which options win under which weighting regimes. The supporting file `reference/sensitivity-analysis.md` is loaded before a ranking is presented as final.